**Customer-paid requests are included in back-end usage figures**

A request that your linked customer paid for still counts in the usage that your server reads for that customer's user profile, alongside the requests charged to you. The Claude Console's User profiles page counts both kinds too. When an app in the Claude Platform OAuth beta uses Linked billing and needs these per-profile numbers in code instead of in the Console, the interface to call is the Usage and Cost Analytics API.